**Q: With several tabs open, if I leave out the tab in a Claude Messages API browser `scroll` call, it just goes to whichever tab is active, right?**

That's right. Browser tools in the Claude Messages API such as `scroll`, `scroll_to` and `get_page_text` accept an optional `tab_id`, which names the tab to act on. When `tab_id` is omitted, the tool defaults to the active tab. Supplying the field directs that call at the specific tab it names. The active tab itself can be changed with the `switch_tab` tool, which makes the tab with a given `tab_id` the one that actions without a `tab_id` apply to.